**Is there a Claude plugin that gives me throwaway inboxes for testing my app's account emails?**

Yes. Proxy Mail QA is a plugin in the Claude marketplace that provides test inboxes for the emails an app sends around accounts. Its listing names four kinds: sign-up emails, login-code emails, magic-link emails (where the user signs in by following an emailed link) and password-reset emails. The listing has an "Add to Claude" button, and the plugin bundles a connector together with a set of skills for different kinds of email testing.